**I can't find any MCP conversion methods in the Anthropic C# SDK. Am I missing a package?**

Probably. In C#, the client-side MCP helpers, which convert between Model Context Protocol (MCP) types and Claude API types, ship in a separate package called `Anthropic.Mcp`. The MCP client itself comes from a different place, the official `ModelContextProtocol` package on NuGet. Add both to your project:

```bash
dotnet add package Anthropic.Mcp
dotnet add package ModelContextProtocol
```

The helpers are for applications that manage their own MCP client connection. One example is `BetaMcp.ListToolsAsync(mcpClient)`, which converts MCP tools to Claude API tools.